Anthropic's "Building effective human-agent teams" (June 24, 2026) compares getting to know an AI agent with getting to know a new human colleague. Users have to experiment by giving an agent many different tasks, so they can learn what it is capable of, how to describe the goal clearly, what skill files it needs and which prompts work best. The article also says it is important to retest tasks as models change and improve: prompts may need re-wording, and guardrails that used to be helpful may constrain a smarter model from pursuing more creative solutions.